trace-contact, a skill in the Workflow Builder for GoHighLevel plugin from the Claude marketplace, looks at a single person and a GoHighLevel workflow. It finds out why that person did not get a message from the workflow, did not enter it, got stuck in it or left it. The plugin's listing says to use it when someone asks why a contact or customer did not receive a text.